Yuki leads operations at a software studio that merged with a rival, and the two halves still verify staff logins through different systems. The studio has no Claude Enterprise organization, only Claude Console organizations. Yuki assumes that rules out using both login systems under one parent.

Claude's centralized management supports her case. More than one identity provider per company is now generally available, an identity provider being the system that verifies people at sign-in. It applies to two kinds of parent organization, the level that sits above a company's Claude organizations: parents with a Claude Enterprise organization, and parents with only Claude Console organizations. A parent organization over Yuki's studio would fall in the second group, so it could have more than one identity provider.